**`managedMcpServers` in Claude Code server-managed settings**

`managedMcpServers` is a key that lets an organization provide remote MCP servers through Claude Code server-managed settings, available on Team and Enterprise plans. It requires Claude Code v2.1.259 or later. The key accepts `http` and `sse` servers only. It also differs from a `managed-mcp.json` file, which can't be distributed through server-managed settings: the file takes exclusive control, while `managedMcpServers` does not.